**Q: My habit is to rerun only the cases that failed last round, since those are what I'm fixing. Is that fine for iterating on a Claude prompt?**

Change that habit. When hill-climbing a Claude-powered app, meaning you repeatedly modify it and rescore it on a fixed eval, every round should run the full eval: every case, at the rep count you chose (reps are repeated runs of the same case).

The reason is comparability. Running the entire set each round keeps every score in the history directly comparable with every other. A round scored only on last round's failures measures a different set of cases than the baseline did, so its number can't be lined up against the rest.